In code review at an elevator maintenance company, one line draws a comment: `assert frame["metadata"] == {}`. The author added it to the Python service that approves technicians' Claude requests, since every sample he had seen looked that way.

The reviewer is right to object. The service is an AI security server for Inference hooks, available only to Claude Enterprise organizations, and `frame` is the parsed JSON body that Anthropic posts for a verdict. Its `metadata` object is a reserved extension map of string keys to string values. It is sent as `{}` today, but a server must require nothing from it. The assertion breaks if the field is missing, and it breaks again if any key appears.

A tolerant read covers absence, presence, and unknown keys:

```python
metadata = frame.get("metadata", {})
```

The allow or deny decision should rest on other fields.